Employees at Graham's company complain that they can't pass their custom Claude plugins to coworkers. Graham is an Owner, and Owners and Primary Owners of Team and Enterprise organizations control this. Plugin sharing uses the same settings and toggles as skill sharing.

1. He goes to Organization settings > Plugins & skills and clicks the "Policy" tab.
2. To allow sharing between specific people, he toggles on Skill sharing.
3. To allow sharing with groups (Enterprise plans), he toggles on Share with groups. If the organization has custom roles, he must also enable the Share skills with groups capability in the custom role.

Should Graham also want users to publish plugins to the organization library, the Publishing setting on that same "Policy" tab handles it. He can switch sharing off again from the same place.